**Single sign-on and agent tokens side by side**

Single sign-on and agent tokens are optional identity features of self-hosted Claude Managed Agents that the hosted service doesn't have. Single sign-on accepts tokens from your OpenID Connect identity provider and assigns roles by group, and the server API key continues to work. Agent tokens are short-lived and signed. They travel with an agent's MCP calls so the receiver can verify which agent is calling.